**The Observability tools of the Bitmovin connector**

Analyzing Observability data is the first capability that Bitmovin names for its Claude connector, and Observability also accounts for the largest group of tools on the connector's Claude marketplace listing. Eleven tool names start with `observability_`. Their names fall into three families.

The first family concerns impressions and has three members:

```
observability_analyzeImpression
observability_fetchImpressions
observability_getImpressionOverview
```

A second family holds the query tools. One is a plain query, and the other two add the suffixes GroupBy and Total:

```
observability_query
observability_queryGroupBy
observability_queryTotal
```

The remaining five tools deal with filters, metrics and licenses. Filters and metrics follow the same pattern, each with a "getAvailable" tool and a "search" tool, and licenses have a single tool:

```
observability_getAvailableFilters
observability_searchFilters
observability_getAvailableMetrics
observability_searchMetrics
observability_peekAllLicenses
```

After the prefix, every multi-word Observability name is written in camel case, as in `queryGroupBy` or `getAvailableMetrics`.

Bitmovin's listing also describes how metrics can be displayed. With MCP Apps, the connector presents QoE (quality of experience) and ad metrics as interactive charts. The same mechanism, Bitmovin says, streams DASH or HLS playback directly in the chat. Observability analysis is one of several tasks the listing advertises: getting insights on ad performance, streaming video with Player, managing Encoding jobs, running Stream Lab tests and managing support tickets are the others it names.